Workload authorization grants for Claude Managed Agents are a beta feature on the Claude API, under the beta header `managed-agents-2026-04-01`. They are available by request, through the form at https://claude.com/form/workload-authorization-grants. A grant is a short-lived JWT that identifies an agent and its organization to an OAuth authorization server. Its format is based on the IETF Workload Authorization Grant draft specification, draft-carleton-workload-authz-grant.